**Keeping a view of Google Drive current without re-listing**

A client that needs to stay in step with Google Drive could list all the files again on every run, or it could read only what was modified since its last check. The google-drive plugin in `anthropics/claude-tag-plugins` recommends the second approach in its Drive API v3 endpoint reference. Incremental sync works from a log that records each modification the user can see and is read from a cursor, a saved position in that log. In the Drive API v3, this log is called the changes feed.